Access to the Admin API and a key from https://platform.claude.com/keys/admin-keys are what a Claude Console organization on the Claude API needs in order to read its daily Claude Code metrics programmatically. That address is the Claude Console's Admin keys page, where the Console Admin API key is made. With both in place, the organization pays nothing to call the Claude Code Analytics API.